**Q: I'm subclassing the computer toolset, and my task only needs clicking and typing. I assume I still have to stub out every other action so that nothing breaks?**

There's no need for stubs. In the computer toolset, the beta class for computer use in the Anthropic Python and TypeScript SDKs (Python SDK 1.12.0 or later), you implement only the actions that the task needs. A job that fills in a field and presses a few buttons can get by with three methods: `screenshot`, `left_click` and `type`. Any action that you don't implement is sent to the Messages API as disabled.